**Q: Funny thing: I never typed in any examples, yet `USER_EXAMPLES` has an entry after my first run of the Claude Cookbook synthetic test data recipe. Where did it come from?**

A: It is the test case Claude just generated. After parsing the reply, the Python recipe "Generate synthetic test data for your prompt template" appends `extracted_variables`, a dictionary mapping each template variable name to its generated value, to that list:

```python
USER_EXAMPLES.append(extracted_variables)
```

`USER_EXAMPLES` is the same list passed as examples to `get_test_data`, the helper that asks Claude for a test case. A later call therefore includes earlier generated cases as examples:

```python
result = get_test_data(prompt_template, USER_EXAMPLES, planning_text)
```

To start without them, reset the list with `USER_EXAMPLES = []`, as the recipe does before rerunning with an edited plan.